Swapping the model in a Claude API request can break code that appends operator instructions to the conversation as `role: "system"` entries. Such entries, known as mid-conversation system messages, are available on some models only. A model that lacks support rejects the request with HTTP status 400. When debugging, look for this exact wording in the error: `role 'system' is not supported on this model`. Seeing it means that `messages` contains a system entry and that the chosen model cannot take one.